**Q: `openshell doctor check` passes on my rootless Docker machine, so Docker can't be why the claude-quickstarts `openshell/` demo fails to create sandboxes, right?**

It can be, because `openshell doctor check` passes anyway in this case. The telltale sign is that `on-work.sh`, the script that starts an NVIDIA OpenShell sandbox for a claimed session, exits 1 about 15s after `(creating)` with `ControlSupervisorStartFailed: Docker supervisor exited before becoming ready` and `failed to connect to OpenShell server`.

Each sandbox has a supervisor container that uses host networking and dials the OpenShell gateway on `127.0.0.1`. Under rootless Docker, that address is RootlessKit's loopback rather than the host's, so the supervisor never reaches the gateway. The demo's runbook records a workaround using `10.0.2.2` that worked on the one rootless host tested.